**Q: Error-handling rules in plugin-dev's example code-standards skill?**

The `code-standards` skill in `code-quality`, the sample plugin shown by the plugin-dev plugin in anthropics/claude-plugins-official, lists five practices under "Required Practices" for error handling:

1. Never swallow errors silently.
2. Always log errors with context.
3. Use specific error types.
4. Provide actionable error messages.
5. Clean up resources in finally blocks.

These appear in `skills/code-standards/SKILL.md`. A JavaScript example pattern follows them there, in which a caught error is logged with its message and stack and then thrown again as the specific type `DataProcessingError`.